**I'm new to this and was going to dump every paper I could find online into the uploads folder for my trial forecast. The agents just treat documents as passive data, right?**

That assumption is mistaken. The README for clinical-trial-forecast, the skill in Anthropic's anthropics/life-sciences repository that estimates a clinical trial's probability of success, warns that "Text in your files can steer the agents." The records, papers and protocols you supply are read by the skill's agents, and what those files say can influence what the agents do. Its advice has two parts. Use sources you trust when you fill the `uploads/` folder, and check claims against their sources once the run gives you results.